Snowflake Cortex Code is a plugin listed in the Claude plugin marketplace on claude.com. According to its listing, the plugin automatically routes Snowflake prompts from Claude Code to Cortex Code for execution. Claude Code is where a prompt about Snowflake starts, and Cortex Code is where the plugin sends that prompt to be carried out.